**Target metric, scope and artifact in the analyzer's brief**

The analyzer's brief, in eval hill-climbing of a Claude-powered app, frames what the subagent may propose. Besides train traces and scores, it contains the current version of the artifact being iterated on, the scope and off-limits list agreed with the user, and the metric this round is targeting. For round 1, that target is the agreed goal, stated along with the guardrail metrics, which are the ones that must hold while the target moves.